**Q: I've built plenty of tool loops, and waiting on lookups one at a time hurts. Can the code in Programmatic Tool Calling fire several calls at once?**

Yes. In Programmatic Tool Calling (PTC) on the Claude API, Claude writes Python that calls tools in the code execution environment, and that code can run calls in parallel with `asyncio` inside `async def main()`. In the Claude Cookbook example (November 24, 2025), claude-sonnet-4-6 built a list of calls and awaited them together:

```python
import asyncio

async def main():
    exceeded_ids = ['ENG001', 'ENG003', 'ENG007']
    budget_tasks = [
        get_custom_budget({'user_id': emp_id})
        for emp_id in exceeded_ids
    ]
    budget_results = await asyncio.gather(*budget_tasks)
```

Here `get_custom_budget` is the example's mock tool for custom travel budgets, and `budget_results` collects the results for the three employees.